When a staff member on a Claude Team or Enterprise plan asks something that depends on information in Google Drive, Gmail, Microsoft 365 or Slack, Claude can read from that system if it is connected and relevant to the request. Taking actions in the system is possible too, provided the organization permits them. The feature behind both abilities is connectors. A CRM can be reached through a custom connector, and other systems are supported as well.